An on-call engineer for a pet-boarding booking assistant sees 400 responses whenever the chat tries to turn Claude's effort down. The change uses per-message effort, a beta feature in which an empty `system` message carries `output_config.effort`. Three causes are documented:

1. **No beta header.** Without `mid-conversation-output-config-2026-07-01`, the error is `messages.N.output_config: Extra inputs are not permitted`, where `N` is the `system` message's index.
2. **Unsupported model.** Claude Fable 5, for example, returns `output_config.effort requires a model that supports per-turn effort; this model does not`. On Amazon Bedrock, such models and Claude Opus 5 return `Extra inputs are not permitted`.
3. **Thinking is off.** This affects Claude Opus 5 and Claude Haiku 5.5 with `thinking: {"type": "disabled"}`, and Claude Sonnet 5.5 with `thinking: {"type": "between_tools"}`. Omitting `thinking` or sending `thinking: {"type": "adaptive"}` resolves it.